# Briefing: what Glean error bodies can be relied on

**Subject.** This briefing covers error handling for the Glean Client REST API as documented for the enterprise-search skill in Anthropic's claude-tag-plugins repository.

**Where structure exists.** Real Glean returns a structured error body for two statuses on `/search`: `403` and `422`. The body is an object called `ErrorInfo`:

```json
{"errorMessages": [{"source": "...", "errorMessage": "..."}]}
```

A `403`, like a `401`, means the credential is not configured or lacks access. A `422` means an invalid query, one with unparseable operators or an unknown enum value.

**Where it does not.** All other 4xx responses and all `/getdocuments` errors lack a published body schema, so they may be empty or plain text. Glean-compatible backends sometimes answer with `{"detail": "..."}`, which should be treated as a backend convention rather than part of Glean's spec.

**Per-document errors.** The skill's example for fetching full text posts `{"documentSpecs": [{"id": "12345"}], "includeFields": ["DOCUMENT_CONTENT"]}` to `${GLEAN_BASE_URL}/rest/api/v1/getdocuments` and checks the returned entry before reading it:

```bash
jq -r '.documents["12345"] |
      if .error then "ERROR: \(.error)"
      else .content.fullTextList | join("\n")
      end'
```

An entry with `.error` set prints `ERROR:` and the message, and any other entry prints its text segments joined by newlines.

**The HTML case.** A web page in place of JSON, whatever the status, almost always shows a wrong host: `GLEAN_BASE_URL` is set to the web UI host when it should name the API/backend host.